**Worksheet: preparing a fixed-price quote for a Claude API project**

A contractor has been asked to quote for a tool that sorts incoming supplier emails with the Claude API. Each blank on the worksheet below is filled from one page of the Claude Platform documentation.

*Line 1: features the build will use, and where each is available.* The Features Overview at `https://platform.claude.com/docs/en/build-with-claude/overview.md` lists the platform's features with the purpose and availability of each. The contractor reads it first, since the choice of features shapes the rest of the estimate.

*Line 2: candidate models.* Models Overview, `https://platform.claude.com/docs/en/about-claude/models/overview.md`, holds the current model ID, context window, pricing and comparative latency for every Claude model on a single page. The contractor copies the exact IDs of two candidates and compares their context windows with the longest email thread in the sample.

*Line 3: unit rates.* Claude API prices are given per million tokens, with a figure for input and a figure for output. The current numbers are on the Pricing page, `https://platform.claude.com/docs/en/about-claude/pricing.md`. The worksheet therefore needs two volume estimates, tokens sent and tokens generated, each divided by one million and multiplied by its own rate.

*Line 4: ways to bring the total down.* The Cost Optimization page compares cost per task across effort levels and across models. It also covers measured cost levers, the savings from caching and batching, budget controls and guidance on using several models. Its slug is longer than its title suggests: `optimizing-for-cost-and-intelligence`, as in `https://platform.claude.com/docs/en/about-claude/models/optimizing-for-cost-and-intelligence.md`.

Line 3 gives the price of a token, and line 4 addresses the price of one sorted email, which is the figure closest to what the client is buying.